Live streaming, Q&A and interpretation each have their own controller in the Zoom Windows Meeting SDK, and the Zoom plugin's singleton hierarchy guide (in Anthropic's knowledge-work-plugins repository) marks all three as Windows-only. A developer starts at `IMeetingService` in every case. To enable interpretation, the destination is `IMeetingInterpretationController`. To add Q&A questions, it is `IMeetingQAController`. To start a live stream, the developer navigates to `IMeetingLiveStreamController`.